Picking between the two faster Claude API options comes down to what accompanies speed. If the task also demands intelligence, the match is Claude Sonnet 5.6, ID `claude-sonnet-5-6`, the successor to Claude Sonnet 5.5 (`claude-sonnet-5-5`). If cost-effectiveness is the companion goal, the match is Claude Haiku 5.5, ID `claude-haiku-5-5`, the successor to Claude Haiku 4.5 (`claude-haiku-4-5-20251001`). Unlike Claude Opus 5.6 and Claude Fable 5.2, these four models can be used without 30-day data retention.